Values in `inference.headers` come in two forms on a self-hosted Claude Managed Agents server, which adds those headers to every model call. A fixed value is text that you write in quotes, such as `"0042"`. A per-call value has the form `{ from: <source> }`, for example `{ from: session_id }` for the ID of the session. Quote every fixed value: the server refuses to start when an unquoted one, such as `true` or `0042`, isn't read as text by YAML.